The beta named `thinking-binding-controls-2026-08-01` unlocks a preserved thinking control in the Claude Messages API. That control is `block_binding`, which a request places in its `thinking` field next to `type`. It is offered when the type is `"adaptive"`, where Claude determines whether and how much to think, or `"enabled"`, the deprecated mode that thinks against a token budget. Support for those two types depends on the Claude model.